**What to send the person who signs an AI use policy**

Whoever signs an organization's AI use policy for Claude Team or Enterprise should get Anthropic's public answers on training and storage. A Claude admin can forward the Privacy Center articles titled "How long do you store my organization's data?" and "Is my data used for model training?". For contractual data terms, security documentation, sub-processors and certifications, the places to look are the Data Processing Addendum and the Anthropic Trust Center.